A platform engineer has been asked to list every kind of outside tool her company could hook up before the team starts using the Engineering plugin from Anthropic's knowledge-work-plugins repository. She wants a complete checklist.

The Engineering plugin defines seven connector categories. Each has a placeholder, a name prefixed with two tildes that plugin files use for whatever tool the user connects in that category:

```
~~chat
~~source control
~~project tracker
~~knowledge base
~~monitoring
~~incident management
~~CI/CD
```

Her checklist therefore has seven rows: Chat, Source control, Project tracker, Knowledge base, Monitoring, Incident management and CI/CD. For each row she writes down which product her company uses and whether it has an MCP server, since any MCP server in a category works with the plugin. The plugin's commands also work standalone, with pasted code or uploaded files.